**Where do I set up connectors and limit them to certain groups in Claude Enterprise?**

Go to Organization settings. The connectors you add and each group's connector scoping live there, with your groups and their role assignments.

By default, one step stays outside your control. This is the member gate, where each member connects their own account and authorizes Claude to act as them. If you use enterprise-managed authorization (EMA), which provisions access centrally through your identity provider, you set up the member gate centrally in Organization settings as well. EMA is available only for connectors whose provider has built support for it, so some connectors will still need members to connect their own accounts.